Counting neutrophils by hand across tissue slides has eaten a graduate student's week, and raw totals mislead him because some slides hold far more tissue than others. Owkin's Pathology Explorer, reached through the Owkin connector in Claude, supplies both a total and a density for H&E slides from TCGA cohorts. The feature `count_{cell_type}` is the total number of cells of that type detected in the slide. The feature `global_density_{cell_type}` is that type's density per unit area of tissue, which is the figure that addresses his problem of unequal tissue amounts. Both exist for six cell types: lymphocytes, neutrophils, plasmocytes, fibroblasts, eosinophils and cancer cells. He can ask Claude for the count and global density of neutrophils on the slides he cares about. The integration is for Research Use Only.